A logistics company has a Claude-based dispatch assistant, and any team can add its own packaged instructions by dropping in a folder. Last week the warehouse team added one, and the assistant began giving worse answers to drivers' routing questions. Nobody had tested the addition.

These packages are Agent Skills: directories that hold a `SKILL.md` file plus any bundled scripts or resources. An Agent Skill can degrade an agent's performance in three ways. It can trigger incorrectly, it can conflict with other Skills, or it can give poor instructions. Any of the three could explain the dispatch problem.

On Claude Platform, the enterprise practice is to require evaluation of every Skill before any production deployment. Under that rule, the warehouse team's folder would reach drivers only after it had been evaluated and approved.